"Fair and balanced" is the standard behind three kinds of flagged content: talk of potential benefits that shortchanges material risks or limitations, references to specific investment advice such as cherry-picked winners, and choices about which performance results to include or exclude or how time periods are presented. A final item covers anything otherwise materially misleading. Taken in that order, these are the fourth, fifth, sixth and seventh general prohibitions of Rule 206(4)-1(a), as set out in the July 2026 snapshot that is the SEC compliance checklist of Anthropic's Claude for Financial Advisors plugin.